The moment a link-submitted credential for the Claude Code agent proxy goes live is the moment an organization owner enables it: its rule moves from disabled to enforce and traffic begins to use it. Who submitted and who enabled are found on different events in the Compliance API's GET `/v1/compliance/activities` results. The teammate is the actor on the prior `ccr_agent_proxy_provisioning_link_submitted` activity, and the owner is the actor on the activity for the enabling step, `ccr_agent_proxy_provisioning_link_enabled`.